If an Etsy seller decides that a bulk change was a mistake, or says undo, revert or go back, the listings' old prices, tags or materials can be put back. Undoing a bulk edit in this way is the job of undo-bulk-edit, one of the six skills in Bulk Edit Listings for Etsy, a plugin in the Claude marketplace for editing many Etsy listings at once.